Hana is a technical writer who keeps a settings file and a standard document outline inside her team's Claude Code plugin. She needs a command to read both, so generated docs follow the house layout without anyone pasting files by hand.

Both jobs use the @ file-reference syntax combined with `${CLAUDE_PLUGIN_ROOT}`, the variable that points to the plugin's location. The command-development skill of the plugin-dev plugin (anthropics/claude-plugins-official) shows two forms. The first loads a plugin configuration file:

```markdown
@${CLAUDE_PLUGIN_ROOT}/config/config-name.json
```

The second brings in a plugin template to use for generation:

```markdown
@${CLAUDE_PLUGIN_ROOT}/templates/template-name.md
```

Hana replaces `config-name` and `template-name` with her own file names. The skill's `gen-api-docs.md` example does the same thing, referencing `@${CLAUDE_PLUGIN_ROOT}/templates/api-documentation.md` next to the API file `@$1` and asking for documentation that follows the template.